**C# developer here: where is the advisor's text, and why does it look unreadable?**

*Claude advisor tool, `claude-sonnet-5` as the main model, `claude-opus-5-6` advising.*

Look for the `advisor_tool_result` block in the response's `Content`. C# and Go capitalize that name; elsewhere it is `content`.

The unreadable part comes from your choice of advisor. With the advisor tool (beta), `claude-opus-5-6` returns encrypted advice. The executor, which is your main model, can read it, but your application can't. To read the advice yourself, name `claude-opus-4-8` as the advisor in the tool definition, shown here as JSON:

```json
{
  "type": "advisor_20260301",
  "name": "advisor",
  "model": "claude-opus-4-8"
}
```

The request still needs the beta header `advisor-tool-2026-03-01`.